**Getting a GitLab or Bitbucket repository into a cloud session**

Code hosted on GitLab, Bitbucket, or any other non-GitHub host can't be cloned in an Anthropic-hosted environment, but it can still be delivered to a Claude Code cloud session by sending it as a local bundle. Plan for a one-way trip, because whatever the session produces cannot be pushed back to the original remote from the session. The setting that sends the repository as a bundle is:

```
CCR_FORCE_BUNDLE=1
```